ArchiveMemoryStore archives a memory store, the persistent cross-session memory of Claude Managed Agents (beta):

```
POST /v1/memory_stores/{memory_store_id}/archive
```

After archiving, the store can't be attached to new sessions and can't be written to. Reads through the API still work, as do deletes and redaction. The action is one-way, since no unarchive operation exists.